**Q: I'm a recruiter, and a colleague sent me Anthropic's Claude Cowork product guide. Who is it written for, and what would I get out of reading it?**

Recruiters are named in its audience. Anthropic's Claude Cowork product guide is aimed at analysts, PMs, operators, researchers, marketers, recruiters, and anyone else whose day is spent moving information between systems. It covers Claude Cowork, a version of Claude that reads and writes files on your computer, uses your connected work apps, and runs multi-step tasks for you. The guide says that by the end you will have three things: a working understanding of Claude Cowork, six workflows to try, and pointers for going deeper.